**Decision guide: which way should people join your Claude Team or Enterprise organization?**

Claude Team and Enterprise organizations offer several ways to bring people in. Choose by who should start the process.

**You have a list of names.** An Admin or above invites them from Organization settings > Members with "Add member," setting each person's seat type and role. "Bulk add" accepts many addresses at once, separated by commas or new lines. The addresses must use an allowed email domain.

**You want to post one announcement.** Use the invite link, a shareable URL that Admins and above can generate and copy from Organization settings > Organization and access. It can go in a Slack channel, an email thread or a team wiki, and nobody has to enter individual addresses. Disabling it invalidates every existing link immediately, and regenerating it invalidates the previous one. The link is on by default for new Team organizations and off by default for Enterprise plans without single sign-on (SSO), where admins can enable it on the same settings page.

**You want colleagues to find you.** Enable discoverability. With organization discovery, people whose email domain matches can find the organization during signup and ask to join without any invitation. You decide whether they are added automatically or need your approval.

**You want existing members to invite teammates.** Member-to-member invites, when enabled, let any member, admin or not, enter a teammate's email from the account selector in Claude. The allowed-domain rule still applies, and the invitee receives the default member role and the lowest available seat tier.

**Your organization uses SSO.** Invite links are not available. Member provisioning is managed through your Identity Provider.